In Anthropic's Verification Portal, the message “The Claude Platform organization on this account is already managed under another Verification Portal profile” is one possible result of clicking **Refresh** on a linked cloud account. It leaves the Claude Platform organization unlinked and has two ways forward. One is to sign in as an admin of the organization that the message refers to. The other is to contact Anthropic support at https://support.claude.com/en/articles/9015913-how-to-get-support.